**Expired or broken export link after a Claude account closure**

Time matters when a personal Claude account has closed and the emailed data link is expired or refuses to open. Running the export again, the usual fix for an expired link, is unavailable in this case. Once the account's data has been deleted, nothing can be resent, so Support should be contacted soon, possibly by an owner of the person's organization acting for them. These rules apply to the data export link sent because of the account closure.